Migration day for a veterinary-clinic scheduling tool has a line item that reads "copy everything over from the hosted account." The developer looks for a way to bring the agents and last quarter's conversation history to the new self-hosted Claude Managed Agents server.

That line has to be rewritten. A self-hosted server has its own database and starts empty, and neither resources nor past sessions can be imported from the hosted service. The steps become:

1. Create the agents, skills, vault credentials and memory stores again on the self-hosted server.
2. Update the IDs in the client so that it refers to the new resources.

To confirm the result, the developer opens the console on the self-hosted server. Resources created there don't appear in the Claude Console.